**Using one Claude Tag gateway in more channels**

To make a Claude Tag gateway (your service between Claude and internal systems) available in additional channels, you have two routes. One is to take a bundle that already holds the gateway and apply it wherever you need it. The other is to put the gateway in a further bundle, since membership in more than one is allowed and the gateway follows each bundle's reach. A note saying the gateway already sits in a bundle doesn't signal a problem. Bundles that already include it are simply left out of the **Access bundle** list.